Noor is building a request template in her team's HTTP client for unlinking Claude Tag Bundles from Slack channels. The method and URL are filled in, and she now wants to know which version and beta headers to save with the template.

Detach Bundle, the beta Claude API organization endpoint `DELETE /v1/organizations/claude_tag/bundles/{bundle_id}/targets/{target_id}`, lists two headers, both optional. `anthropic-version` is a string, and `anthropic-beta` is an array of `AnthropicBeta` values. The example request for this endpoint sends these values:

```
anthropic-version: 2026-10-21
anthropic-beta: experimental-claude-tag-2026-10-21
```

Noor can store both lines in the template, together with the example's authentication header, `Authorization: Bearer $ANTHROPIC_API_KEY`. Teammates then only need to fill in the Bundle's `capp_` identifier and the Bundle Target's `btgt_` identifier.